The last diff in a Claude API preserved-thinking migration sets `prefix_mismatch_behavior` for production and contains nothing else. Preserved thinking, on models like Opus 5.5+ and Claude Fable 5.2, invalidates thinking blocks when earlier conversation content is edited. The per-cause fixes ship first. The setting follows only when the slice, meaning the captured conversations being replayed, shows zero new drops for every cause that was fixed, and only with explicit approval. `"error"` is ruled out as long as a measured cause stays unfixed.